**Sent an interrupt, session still says `running`. Bug?**

**Answer:** Probably not. On Claude Managed Agents (beta), the `user.interrupt` event stops the model response immediately, although a tool call that is already running can complete first. The session then goes `idle` and resumes when you send your next message. The exception is a workflow run: an open run keeps the session `running`, and an interrupt ends no workflow run. If your agent has runs open, also send a `user.message` that asks the agent to stop them.

Keep in mind that interrupting reverses nothing. Whatever the agent already did or already sent stays done.